A freelance developer has tracked down a bug in the Anthropic TypeScript SDK and fixed it in the function where he first saw it. The tests pass, and he is about to open a pull request with that single change.

Before he does, the repository's CLAUDE.md gives him a reason to search further. The guide for anthropic-sdk-typescript notes that much of the hand-written logic exists more than once, for example once for each way to send the same request. A fix to one copy goes to the other copies in the same PR, so he needs to find them and patch them together. The guide also states a preference for the longer term: sharing the logic through an internal helper beats keeping copies in step.